Suppose Claude saved a note in Claude Code's auto memory that is wrong or out of date. Because the auto memory files on your machine are ordinary markdown, you can change or remove that note whenever you like. There's no need to leave the session to find the files: run the `/memory` command to browse and open them. Where that command shows a **View memories** entry, choose it to review or delete what was saved.